**Finding a server's name, version and capabilities in MCP 2026-07-28**

To locate a server's name and version on a modern (2026-07-28) MCP connection, for example while debugging in the MCP Inspector, look in the result's `_meta` for the key `io.modelcontextprotocol/serverInfo`. The protocol versions that the server supports are listed as `supportedVersions`, its guidance is in `instructions`, and its `extensions` are part of `capabilities`. The request that provides those three items is `server/discover`.